**So Claude Code timed out on launch, and the message says my hooks hadn't finished. I do have a couple of hooks configured for startup. What are my options?**

When a `Subprocess initialization did not complete within` error says that SessionStart or Setup hooks hadn't finished, begin by checking how long yours run. The error means the Claude Code process didn't report in time that it was ready, so the VS Code extension or Agent SDK application that launched it stopped it. Once you know which hook is slow, you have three fixes:

- Make the slow hook finish sooner.
- Lower the hook's `timeout` field, if it is a non-async hook.
- Remove the hook.